**I'm sending dozens of images to Claude Opus 4.8 on Google's managed platform. How much context do I get, and is the token count the only ceiling I need to watch?**

Claude Opus 4.8 gets 1M tokens. On Claude Models on Google Cloud (Google managed), that window size applies to Claude 4.6 and later models, and to Claude Mythos Preview. Every other Claude model there, Claude Haiku 4.5 for example, has a context window of 200k tokens.

Tokens aren't the only limit. Google Cloud's Agent Platform, which hosts this offering, caps a request payload at 30 MB. Large documents or a big set of images can reach 30 MB while the request is still under the token limit, so track the payload size in bytes too.